**Compaction and preserved thinking**

Shortening a long conversation can conflict with preserved thinking on the Claude API. On models that have it, such as Claude Mythos 5.2 and Claude Haiku 5.5, the API recomputes a record of the `system` prompt, the `tools` and the earlier messages, and requires a match with each `thinking` block's `signature`.

Where the shortening happens decides the result. Client-side compaction rewrites earlier turns, which breaks the match. The check compares the conversation as the client sent it, so the API's own threshold compaction and context editing never count as edits. On-demand compaction is also among the server-side shapes that the check honours. It is in beta, under the name `compact-2026-09-04`.

Without that beta, keep-tail compaction and background compaction have no natural append-only form, meaning a version that leaves sent content untouched. A migration then records the cause as *measured and decided*. The entry states the measurement taken, the cost of keeping the edit, and the chosen setting. The setting is `"error"` when a mismatch can only mean a bug, and `"drop_block"` to degrade and keep serving. It is set explicitly, because defaults differ by model and by surface. Production should never run `"error"` while a measured cause remains unfixed.

Two things inform the decision. The first is the baseline, which has three numbers: what share of conversations break, the median and range of the turn at which the first break occurs, and the replayed-thinking coverage of the measured slice. The second is the platform. The opt-in controls for preserved thinking do not have one availability across platforms, so a team confirms them for the platform that it uses.